**Deciding whether to add the Melon plugin to Claude**

*Which language is needed?* Language is the first thing to settle. The Claude marketplace listing for Melon states that the service is currently offered in Korean only. An English version, the listing says, is scheduled "within this year," and October is given as the anticipated month of release. The listing describes that version as planned, so someone who needs English should treat it as a future release.

*What is the plugin for?* Melon brings music charts, personalized picks and a view of one's listening habits together in Claude. It can also play songs, and that playback happens directly in the Melon app.

*Does it work with a person's own listening?* It does. Of the tools on the listing (the named operations Claude can use through the plugin), six begin with `mymusic` and deal with the user's personal data. Four have names that refer to recent content, playlists, most-played songs and likes: `mymusic_get_recent_content`, `mymusic_get_playlists`, `mymusic_get_most_listened_songs` and `mymusic_get_liked_list`. The other two have names that refer to fan artists and a "temperature": `mymusic_get_fan_artists_with_temperature` and `mymusic_get_my_fan_artist_temperature_history`. The listing gives these names without defining what temperature measures.

*Who does it suit today?* Going by the listing, the present fit is a Korean-language user who wants to browse Melon charts, get recommendations, look at their listening habits and start songs in the Melon app.